**The `ListToolsRequestSchema` handler in a Claude Code channel**

The `ListToolsRequestSchema` handler is what Claude queries at startup to discover the tools a channel server offers. A channel is an MCP server that pushes events into Claude Code, in research preview. The TypeScript handler below, set on the `Server` instance `mcp`, returns one tool named `reply` with a description and an `inputSchema` of type `object`. Its two string properties are both required: `chat_id` is the conversation to reply in and `text` is the message to send.

```ts
mcp.setRequestHandler(ListToolsRequestSchema, async () => ({
  tools: [{
    name: 'reply',
    description: 'Send a message back over this channel',
    inputSchema: {
      type: 'object',
      properties: {
        chat_id: { type: 'string', description: 'The conversation to reply in' },
        text: { type: 'string', description: 'The message to send' },
      },
      required: ['chat_id', 'text'],
    },
  }],
}))
```